**Q: Once I save Claude Models on Google Cloud (Anthropic managed) as our provider in the Enterprise Admin Console, standalone Claude Code and the Microsoft 365 add-in pick it up too, right?**

They don't. That connection serves Claude Desktop on 3P, and the other two products behave differently.

Claude Code running outside Claude Desktop ignores the connection. It uses whichever provider and credentials the computer itself sets, and if the computer sets no provider, Claude Code doesn't start. The Claude for Microsoft 365 add-in can't connect through this connection at all.

If your organization manages either product from the console, check that before you save this provider under **Organization settings > Desktop 3P > Connection**.